**Q: Someone at a conference mentioned Solara. That's Panorama's AI product running on Claude, correct?**

Correct. Solara is a platform from Panorama, the K-12 education company, and Claude powers it. Anthropic's case study on Panorama describes Solara as “A purpose-built generative AI tool that processes student data while maintaining privacy compliance.” It appears first in the case study's list of AI capabilities that Claude powers across Panorama's educational platform, ahead of dynamic data summaries, pattern recognition and strategic recommendations. Panorama accesses Claude in Amazon Bedrock.